To avoid repeating questions a plant has already answered, Claude is told to look up timing details when it starts on a root cause timeline in Claude for Manufacturing. The clock skew observed in the offset self-check, the production-day boundary, the rule for attributing cross-midnight shifts, and every system's timezone along with whether its timestamps are zone-aware or naive were all captured by `onboarding`. The `root-cause-capa` skill directs Claude to read them from the `## Plant context` block.